How can a client know that an agent's output file is fully uploaded? In Claude Managed Agents, a beta feature, the session going idle is not the signal, since a file can take a few more seconds to surface. Files become visible shortly after the agent is done writing them, so an absent one calls for a brief wait and another listing. The reliable sign of a complete upload is the file's appearance in the Files API list for the session.